**Finished writing my MCP App. How do I run it locally? I'm on Windows, my teammate is on a Mac.**

Build the UI first, then start the server. These commands assume the standard MCP Apps project setup, where the `build` script in `package.json` runs `vite build` and the `serve` script runs `npx tsx server.ts`.

On macOS or Linux:

```bash
npm run build && npm run serve
```

In Windows PowerShell, separate the commands with a semicolon:

```powershell
npm run build; npm run serve
```

With the default configuration, the server is then available at `http://localhost:3001/mcp`. A running server does not show the interface on its own. To see the app render, connect it to an MCP host that supports MCP Apps, such as Claude or the basic-host test host.